**Skill caching in the MCP Skills extension**

Caching under the MCP Skills extension (`io.modelcontextprotocol/skills`) is recommended: hosts SHOULD cache verified skill content on demand. A cache stored on disk MUST follow one of two designs. In the first, the host prevents the model, its tools and other users from modifying the cache and keeps the files immutable. In the second, the host verifies the cached bytes on every access.